**Q: How do I look up the dated snapshot that `claude-opus-5-6` resolves to? I want the underlying ID for reproducibility.**

There is nothing underneath it to find. Starting with the 4.6 generation, a dateless Claude model ID is itself the pinned snapshot, so `claude-opus-5-6` already identifies one fixed version of Claude Opus 5.6. The Claude API alias for that model simply repeats the same string.

The pattern you remember comes from models before the 4.6 generation. For those, the alias is a convenience pointer that resolves to a dated ID. Every Claude model ID, dated or dateless, is a pinned snapshot, so recording `claude-opus-5-6` in your logs identifies the model exactly.